**Q: I disconnected our only Slack workspace and now it's missing from the list. How do I get it back?**

Disappearing from **Connected workspaces** is normal, since any workspace you disconnect from Claude Tag drops off that list. Because it was your sole connected workspace, Claude Tag admin settings now show a message at the top saying it was disconnected from Slack, with a **Reconnect** button.

Click **Reconnect** to open the pairing dialog again. It needs a fresh code, which a workspace admin gets by sending this in Slack:

```
@Claude connect
```

Redeem that code in the dialog. Reconnecting doesn't restore anything: once the deletion triggered by the disconnect has run, the new pairing starts without that data.